**Is there a trash folder or restore call for deleted Claude Tag credentials? I figured I could pull the secret back out of the API if we change our minds.**

Neither route will work. Deleting a credential from a Claude Tag Bundle (the set of outside-service secrets that Claude works with from Slack) can't be undone. The Claude Tag API, in beta for Claude Enterprise organizations only, also never includes the secret in any response, so reading the credential beforehand gives you its name, hosts and settings but not the secret value.

If there's a chance you'll want the credential again, confirm that you hold your own copy of the secret before you delete. Adding the credential back means supplying that secret yourself.